Combining several speed-ups in one Claude API application raises a compatibility question for each of them. When one of the speed-ups is skipping the re-upload of conversation history, every other lever has to pass two tests: does it respect the rules on request fields, and does it depend on anything marked unsupported? Both lists belong to the message thread feature, where calls after a conversation's first send only what is new, and no lever in play is exempt from either check.